Claude Managed Agents is managed infrastructure, currently in beta, that stands in for an agent loop you coded yourself. Most of the code that calls the Messages API repeatedly, executes tools and appends their results to the history can be retired. The repeated call has these forms:

| Interface | Call |
| --- | --- |
| Python | `client.messages.create()` |
| C# | `client.Messages.Create()` |
| Go | `client.Messages.New()` |
| Java, Rust | `client.messages().create()` |
| PHP | `$client->messages->create()` |
| CLI | `ant messages create` |
| curl (HTTP) | `POST /v1/messages` |